**Open prompts delay a new message style**

An open prompt is a permission prompt or a question from Claude that is on screen in the Claude Desktop app's Code tab. While one is showing, a new message style that a Claude Code mod set through `$.theme.set` waits instead of applying. The style appears once the user answers. Message styles work only in the Code tab, with Claude Code v2.1.329 or later; the terminal, the VS Code extension, and the mobile app show messages without them.